**Q: Are the k12-teacher-skills rubrics a finished standard? I'd hate to build on them and find they're frozen, or private.**

They are neither frozen nor private. Learning Commons and Anthropic publish the rubrics openly in the `evals` directory of the GitHub repository anthropics/k12-teacher-skills, so that other developers, researchers and AI-in-education practitioners can inspect the standards, reuse them and help improve them. The two organizations call the rubrics a "living framework." By their account, the criteria are grounded in extensive literature review and expert input, and they intend to revise the criteria as the field learns more and receives feedback. Anyone building on the rubrics should therefore expect that the criteria may change in later revisions.